**Does a screen reader need configuring for Claude Code in VS Code?**

The answer depends on which Claude Code interface you use. In the VS Code extension's chat panel there is nothing to configure, provided the extension is v2.1.236 or newer. If you work in the terminal interface instead, one step is needed: switch on the separate feature of the Claude Code CLI called screen reader mode.